Every morning Jonas, an engineering manager, scrolls through several chat channels and a list of pull requests to learn what happened. He would like one short summary waiting for him, and he has no machine he wants to keep running for it.

The `daily-brief/` quickstart in Anthropic's claude-quickstarts repository posts one short brief to Slack every weekday morning, drawn from your Slack channels and GitHub pull requests. It is built on Claude Managed Agents, which are agents Anthropic runs for you, and it has no host process. Six resources make it up: an agent, an environment, two memory stores, a vault, and a cron deployment. All six are files applied with this command:

```
ant apply
```

Because the resources are files, Jonas's setup comes down to one script plus two vault credentials.